Swift code written for Apple's on-device model already knows how to call `respond(to:)`, stream output, run guided generation, and call tools on a `LanguageModelSession`. Those four capabilities work the same way when the session is backed by Claude. What makes this possible is Claude for Foundation Models, a beta package that conforms Claude to the `LanguageModel` protocol of Apple's Foundation Models framework.